**Putting Azure API Management in front of a Foundry resource**

By default, the Claude and Code tabs of Claude Desktop on 3P with Microsoft Foundry call `https://<resource-name>.services.ai.azure.com/anthropic`. An organization that runs its own gateway or proxy in front of the resource, such as Azure API Management, can replace that endpoint with the gateway's full base URL, path and all, such as `https://llm-gateway.example.com/foundry`. The resource name must still be supplied in `inferenceFoundryResource`. The gateway address goes in `inferenceFoundryBaseUrl` (**Azure AI Foundry base URL**).